**When a workflow restarts and costs more than expected**

Seeing a Claude Code dynamic workflow launch a second time, with a higher bill at the end, usually points to recovery rather than a broken program. One stage went wrong partway through, perhaps because an agent ran out of structured-output retries, and Claude started the workflow again, as it typically does. Finished agents supply their cached results, which limits the repeated work mostly to the stage that broke, though that repeat adds cost. This is workflow resumability within a session, and the sign of it is a failure notification in the run's log.